**Why would deleting one thinking block from the middle of a chat break the later ones, which I never touched?**

Because the blocks form a chain. On Claude models with preserved thinking, such as Claude Fable 5.2 and Claude Opus 5.6, every thinking block records the block it was produced after. Take blocks A, B, C and D. With B removed, C points back to something that's missing, so C and D become invalid. The Claude API request then fails the prefix check and can return a 400 error.

Three kinds of removal leave no gap: the oldest blocks (send C and D), the newest blocks (send A and B), or all four. Each has a cost, since Claude loses the reasoning held in whatever you leave out.